A clinical professor wants new students to hear exactly how review works in her clinic, since other clinics handle it differently. In the legal-clinic plugin of Anthropic's claude-for-legal repository, the `/ramp` student walkthrough ends its list of verification habits with a supervision reminder. The reminder is not fixed text. It follows the supervision style recorded in the clinic's CLAUDE.md, the configuration file that holds the clinic profile:

```
~/.claude/plugins/config/claude-for-legal/legal-clinic/CLAUDE.md
```

The reminder covers what gets reviewed before it goes out and how that review happens, for example through a review queue or by checking with the professor. The professor sets the clinic up with `/legal-clinic:cold-start-interview`, and students then get a reminder that matches it.